The "Always start with the default model and effort level" switch also appears in the role editor for Claude Enterprise custom roles that set their own default model. It makes new conversations start on the default rather than on the model last used. To turn it on, an admin clicks the role, selects the Models tab, chooses a default model for the role, enables the switch, and clicks "Save role."